**`kyc-rules` skill**

`kyc-rules` is a skill included in the Operations plugin in the Claude marketplace. It applies the firm's KYC/AML (know your customer / anti-money laundering) rules grid to a parsed onboarding record. As the plugin's listing describes it, the skill assigns a risk rating, lists every rule outcome with the rule cited, and flags what is missing or escalation-worthy. It is meant to be used after `kyc-doc-parse`, the other skill in the same plugin.